Lucía, an operations analyst at an architecture firm, exports her Claude organization's security results and finds the notes column blank. She can't tell whether colleagues wrote nothing or the notes were never fetched.

The Compliance API's security posture endpoint, `GET /v1/compliance/organizations/{organization_id}/security_posture`, answers this in the response's `comments_status` field. It says whether comments on attestations, the records people save about a control, were read. With `available`, comments were read, so a null `comment` means that there is none or that the attestation was saved moments ago. With `not_enabled`, the endpoint does not return comments for the organization, so every `comment` is null.

The other values are `not_permitted`, `requires_organization_key` and `unavailable`, and each of them also leaves comments null. More values can be added. Lucía's export should read an unknown one as `unavailable`, meaning that comments could not be read.